A systems analyst at a machine shop is building a dashboard and wants one column showing whether a person has signed off on each part's estimating model. She needs to know which states can appear so she can color them.

Her plant uses Anthropic's claude-for-manufacturing plugin, published in the GitHub repository anthropics/claude-plugins-official. Its geometry estimate contract describes a part as the plant would make it: stock, datums, features, setups and operations. Sign-off lives in `approval.status`, a required enum with exactly three values, `draft`, `confirmed` and `declined`.

Because the field is required, every estimate carries one of the three. The skill emits `draft`, and only the estimator moves it, at the review point called Gate 3. An estimate nobody has ruled on looks like this:

```yaml
approval:
  status: draft
  by: null
  at: null
  note: null
```